An esports league's on-call dashboard watches dozens of Kubernetes workloads, yet nothing on it would notice if the certificate on Claude's link to the match-results server stopped refreshing. The link was installed with Helm, and the developer needs something to alert on.

In a Helm install of an MCP tunnel in Claude Enterprise, the `mcp-tunnel-cert-renew` CronJob runs server certificate renewal, so the alert belongs on its failed Jobs. This command reads the certificate's expiry date:

```bash
kubectl -n mcp-tunnel get secret mcp-tunnel -o jsonpath='{.data.tls\.crt}' | base64 -d |
  openssl x509 -noout -enddate
```

While renewal works, the date stays about 30 days away or more. The check applies to installs that use a setup token or your own certificate authority (CA); with your own server certificate, you renew it yourself. An install with a different name uses that name in place of `mcp-tunnel`.